Curiosity nearly causes trouble at a fleet-telematics company. Its Claude Platform setup has one organization behind the customer dashboard and another for an engineering chatbot. While approval for Anthropic's safeguards program is pending, the chatbot's developer wants to sign in from the engineering side "just to look around."

He should not. For Enterprise Frontier Safeguards (EFS, in beta) on Claude Platform, a company that serves customers from a separate organization applies from that customer-serving organization. Its internal organization is linked after approval, as other Claude organizations can be. Until that point, opening the Verification Portal, Anthropic's site for applying to programs, from the internal organization can block the link. The order is therefore: apply from the dashboard organization, wait for approval, and then link the engineering organization.